A tester on a sales software team is writing cases for the meeting-creation step. She needs to know which errors get another attempt, how many, and what is recorded afterwards.

In the Zoom plugin's `createMeetingCommand` example (anthropics/knowledge-work-plugins), the Zoom call `op` is retried with `{ retries: 4, baseMs: 300, maxMs: 5000 }`, and only on status codes 429, 500, 502, 503 and 504:

```ts
try {
  const created = await retry(
    op,
    { retries: 4, baseMs: 300, maxMs: 5000 },
    (e) => [429, 500, 502, 503, 504].includes((e as any).status),
  );

  deps.breaker.recordSuccess();
  await deps.idempotency.put(input.idempotencyKey, created, 3600);
  await deps.queue.publish('meeting.created', { meetingId: created.id, hostUserId: input.hostUserId });
  return created;
} catch (e) {
  deps.breaker.recordFailure();
  throw e;
}
```

On success it records success on the circuit breaker, caches the result under the idempotency key for 3600 seconds, and publishes `meeting.created`. On failure it records a breaker failure and rethrows the error.